**Q: I'm new to this. My team uses Claude in Microsoft Foundry hosted on Azure, and I want to swap old chat messages for a summary whenever my code decides to. What model should I check we're on?**

You are describing on-demand compaction: you send the conversation with the `compaction` parameter, and the summary block that comes back replaces the messages it summarizes. On Microsoft Foundry (hosted on Azure), it is in beta through the Messages API for seven models:

- Claude Opus 5.5
- Claude Opus 5
- Claude Opus 4.8
- Claude Sonnet 5.6
- Claude Sonnet 5.5
- Claude Sonnet 5
- Claude Haiku 5.5

Confirm that your model is one of these, then add the `compact-2026-09-04` beta header.